# Worked example: one query through a Python MCP client

Suppose a developer has a local Model Context Protocol (MCP) server with a tool that returns a caption, a chart and a text report. The client uses the MCP Python SDK (2.4.0 or higher) and `claude-haiku-5-5`, following MCP's Python client tutorial.

**Starting the server.** The developer describes the launch command, and `Client` does the rest: it runs the server as a subprocess, talks over stdio and negotiates a protocol version.

```python
server_params = StdioServerParameters(command="python", args=["server.py"])
```

**Asking Claude.** The `process_query` method appends the query to `self.messages` and iterates over `range(MAX_TOOL_TURNS + 1)`. Each pass makes this request:

```python
response = self.anthropic.messages.create(
    model=ANTHROPIC_MODEL,
    max_tokens=MAX_TOKENS,
    system=SYSTEM_PROMPT,
    messages=self.messages,
    tools=self.tools,
)
```

Assume the first response requests the tool, and the client runs it.

**Converting the result.** Three MCP blocks come back, and each needs a Messages API equivalent:

```python
# TextContent: the caption
{"type": "text", "text": block.text}

# ImageContent with mime_type image/png: the chart
{"type": "image", "source": {"type": "base64", "media_type": block.mime_type, "data": block.data}}

# EmbeddedResource holding TextResourceContents: the report
{"type": "text", "text": block.resource.text}
```

The chart qualifies as an image because `image/png` is among the four types that the Messages API accepts, the others being `image/jpeg`, `image/gif` and `image/webp`. An image of any other MIME type would not be sent as an `image` block.

**Finishing.** The converted blocks go back in a `tool_result`, and the loop sends the next request. If that response asks for no more tools, the query ends. Had Claude still been requesting tools on reaching the `MAX_TOOL_TURNS` limit of 10, the client would have stopped and reported "[Stopped after 10 tool-use turns]".